The results of a message batch are served at GET /v1/messages/batches/{message_batch_id}/results, and the Anthropic Go SDK (anthropic-sdk-go) exposes them as a stream of type `*jsonl.Stream[anthropic.MessageBatchIndividualResponse]`. That stream is the only value returned, so the call is assigned to one variable with no `err` beside it. The method that opens the stream is `client.Messages.Batches.ResultsStreaming`.

```go
// messageBatchID is a string; query is an anthropic.MessageBatchResultsParams
stream := client.Messages.Batches.ResultsStreaming(ctx, messageBatchID, query)
```